**One flaky vote is tolerated, two dissents count**

A single stray objection should not sink a proof, but two objections deserve to be taken seriously. Requiring four confirmations out of five verifiers leaves room for one flaky vote, and setting the refute line at two treats a pair of dissents as real evidence against the proof. That 4-confirm / 2-refute rule over 5 verifiers is what math-olympiad, Anthropic's adversarially verified competition-math plugin for Claude Code, uses as its default vote budget when running on the Sonnet tier.